Feature statuses on a user profile need monitoring for as long as a platform uses Enterprise Frontier Safeguards (EFS) for a customer who applied to Anthropic. On Claude Platform, the three in question are `storage`, `cmek` and `human_review_exemption`, and the platform may use EFS for that customer only while they stay `active`. Completing onboarding doesn't end the checks. To end EFS for the customer, the platform moves their traffic.